**Q: Our team runs an MCP server on a remote host. We call Claude through the Messages API. What's the feature for hooking the two together?**

You want the MCP connector. It is a Claude API feature that lets you connect to remote MCP servers directly from the Messages API, the API you already use to send messages to Claude. A server like yours, running on a remote host, is the case it was built for: the connection is made from the Messages API itself. The MCP connector launched in beta on May 22, 2025, on the same day as the Claude Opus 4 and Claude Sonnet 4 models.